**Q: Finished the Enterprise Frontier Safeguards application flow for the exemption only. What request proves it worked?**

Send one to a supported Covered Model, meaning a model that requires data retention and that the exemption supports. Send it from a Legacy zero data retention (Legacy ZDR) workspace, and make sure that workspace belongs to an internal use organization. A successful response shows that the data retention exemption from the Enterprise Frontier Safeguards (EFS, in beta) application is in place. Without the exemption, the request fails with a data retention error. Choose the model carefully, because one that the exemption doesn't support produces the same failure. This check applies on Claude Platform, Claude Platform on AWS and Claude Models on Google Cloud (Anthropic managed).